A freelance developer named Oleg inherits a storefront with dozens of templates. The content to be hidden from support agents already carries consistent class names and IDs, and he would rather not edit each template by hand.

The Zoom Cobrowse SDK can mask content, meaning hide it from agents, by CSS selector. According to the features reference in the partner-built Zoom plugin in Anthropic's knowledge-work-plugins repository, the developer passes a `masking` object holding a `selectors` array to the `ZoomCobrowse` constructor:

```javascript
const cobrowse = new ZoomCobrowse({
  sdkKey: SDK_KEY,
  token: token,
  masking: {
    selectors: [
      '.sensitive-data',
      '#credit-card-field',
      '[data-private]'
    ]
  }
});
```

The example mixes three selector types: `.sensitive-data` is a class selector, `#credit-card-field` is an ID selector and `[data-private]` is an attribute selector. Oleg replaces them with the names that his templates use.